In `narrative.md`, the model running a `/claude-api hillclimb` loop writes an executive summary of the work on a Claude-powered app. Its scope is every harness change made so far and the effect of each, not only the latest round. The inputs are all the `vN/change.md` rationales and all the `vN/summary.json` results, where `vN/` is the directory for round N. The output is one short paragraph stating which variant is currently winning and why, explained through the changes themselves.